# Worked example: moving an old conversation to Claude Fable 5.1

A stored Claude conversation has three authors of thinking blocks, the reasoning that code sends back from earlier turns. Claude Mythos Preview wrote turns 1–3, Claude Fable 5 wrote turns 4–8, and an earlier model whose requests set `thinking: {"type": "enabled"}` wrote turn 9. That last model belongs to the earlier group: Claude Opus 4.8, Claude Sonnet 5, Claude Haiku 4.5 and earlier Opus, Sonnet and Haiku models. The next request goes to Claude Fable 5.1.

**What Fable 5 had available.** Fable 5 and Claude Mythos 5 read blocks only from each other, Mythos Preview, Claude Opus 5 and the earlier group. Turns 4–8 could therefore build on turns 1–3.

**What Fable 5.1 has available.** Fable 5.1 and Claude Mythos 5.1 read Fable and Mythos 5.1 and 5, Opus 5.5, Opus 5 and the earlier group. They can't read Fable 5.2, Mythos 5.2, Opus 5.6, Sonnet 5.6, Sonnet 5.5 or Haiku 5.5.

| Turns | Author | Read by Fable 5.1 |
| --- | --- | --- |
| 1–3 | Mythos Preview | No; only Fable 5 and Mythos 5 keep that reasoning on a switch |
| 4–8 | Fable 5 | Yes |
| 9 | Earlier group | Yes |

The blocks from turns 1–3 are dropped for the request, unbilled and without an error.

**The thinking setting.** Fable 5.1 has preserved thinking, and such models return a 400 error for `"enabled"`. The request sends this instead, or omits `thinking` for the same result:

```text
thinking: {"type": "adaptive"}
```

Had the requests set `"disabled"` or `"between_tools"`, the step would be to check which thinking types Fable 5.1 accepts before switching.